Webinar data on the Zoom Dashboard, for all users, is spread over eight APIs. Three concern quality of service (QoS): Get webinar participant QoS, List webinar participant QoS and List webinar participants QoS Summary. The others are List webinars, Get webinar details, Get webinar participants, Get webinar sharing/recording details and Get post webinar feedback. The partner-built Zoom plugin for Claude lists the webinar-specific classic OAuth scope for them as `dashboard_webinars:read:admin`.